Migration of a scheduled deployment away from an archived subagent, or from a retiring or retired model, is a three-step procedure in Claude Managed Agents (beta):

1. Update the agent to remove or replace the archived subagent, or make the agent changes that the model retirement calls for.
2. Update the deployment and pass the same agent ID again in `agent` (`Agent` in C# and Go), which moves it to the agent's latest version.
3. Unpause the deployment if it is paused.

On Claude Platform on AWS, a retired model leaves the deployment active, so steps 1 and 2 are the ones to complete.